A genealogy site asks an agent to cross-check thousands of parish records, then unlocks the family tree for editing once the job is over. Which signal should unlock it?

With dynamic workflows in Claude Managed Agents (beta), the agent writes a program that runs many agents, and each execution is a workflow run. The work is finished only when two things are both true. First, every run announced by `workflow_run.created` has sent its `workflow_run.status_ended`. Second, a later `session.status_idle` arrives with `stop_reason` `end_turn`, and your own request, such as an interrupt, didn't cause it.

Interrupts add one rule. If a user halts the agent with `user.interrupt`, ignore idles until you have sent your next `user.message` or `user.define_outcome`. Only an idle that comes after that event can unlock the tree.